A hobbyist is writing a text adventure in Rust and wants Claude to narrate the rooms. Her key is already exported in the shell, and she has been sketching her own code to fetch it, unsure how the program's entry point should look.

The Anthropic Rust SDK supplies `Client::from_env()?` to create the Claude API client, and the SDK reads `ANTHROPIC_API_KEY` automatically. The call sits inside an async `main` marked with Tokio's `#[tokio::main]` attribute, and the function returns `anthropic::Result<()>`, which lets her use `?` on SDK calls. `Client` is imported from the crate root, while `MessageCreateParams`, `MessageParam` and `Model` come from `types::messages`.

```rust
use anthropic::{
    Client,
    types::messages::{MessageCreateParams, MessageParam, Model},
};

#[tokio::main]
async fn main() -> anthropic::Result<()> {
    let client = Client::from_env()?;
    Ok(())
}
```